**Two instances opened, two instances to close (TypeScript)**

Each toolset instance in a combined Claude Opus 5.6 run needs closing, and a single `Promise.all` in `finally` handles the pair. Here `browser` and `desktop` are instances of your driver classes for the beta browser and computer toolsets, and `messages` is your conversation array. With `runToolsEagerly: true`, a call may start while the response is still arriving. The loop itself comes from `client.beta.messages.toolRunner`.

```typescript
try {
  const runner = client.beta.messages.toolRunner({
    model: "claude-opus-5-6",
    max_tokens: 1024,
    tools: [browser, desktop],
    messages,
    stream: true,
    runToolsEagerly: true
  });
  for await (const stream of runner) {
    console.log(await stream.finalMessage());
  }
} finally {
  await Promise.all([browser.close(), desktop.close()]);
}
```